**On Amazon Bedrock, EFS doesn't start until we attach our own S3 bucket, right? What happens to prompts before that?**

That's right. On Amazon Bedrock, Anthropic's Enterprise Frontier Safeguards (EFS), which detects sophisticated misuse while remaining compatible with zero data retention, is live only once you connect your own Amazon S3 bucket. Before you connect it, Bedrock stores copies of your prompts and responses in storage that AWS manages. The EFS guarantees, including zero data retention, apply after EFS is live with your bucket.